A technical lead inherits a teammate's copy of the summarization evaluation from Anthropic's claude-cookbooks repository and wants to know which single file explains how everything fits together. That file is `promptfooconfig.yaml`, the configuration for the Promptfoo evaluation tool, which the README calls "the heart of our evaluation setup."

It defines four sections. Prompts are imported from `prompts.py`. Providers configure different Claude versions and their settings. Tests specify inputs and expected outputs. Output specifies the format and location of the evaluation results. If she wants the results saved somewhere else or in another form, output is the relevant section, and Promptfoo supports various output formats.